**Is allowing the Docker socket in the sandbox harmless?**

I plan to add `/var/run/docker.sock` to `allowUnixSockets` in my Python Agent SDK sandbox settings. It's only a local socket, so the commands stay isolated, right?

**Answer:** They don't. `allowUnixSockets`, a macOS-only list of socket paths in the sandbox's `network` settings, can open access to system services that reach outside the sandbox. The Docker socket is such a case: allowing `/var/run/docker.sock` effectively grants full access to the host system through the Docker API, which bypasses sandbox isolation. The list defaults to `[]`. Add a Unix socket only when it is strictly necessary, and make sure that you understand the security implications of each path before you allow it.